# Briefing: Cognition's Product Direction for Devin

**Company and product.** Cognition builds Devin, an AI software engineer launched in early 2024 and deployed at enterprises including Goldman Sachs, Mercedes-Benz and the US Army. The points below come from CEO Scott Wu and co-founder and CPO Walden Yan, speaking in a Q&A with Anthropic.

**Strategic stance.** Wu does not accept that one product can cover all of code or all of software engineering. He described Cognition's method as picking a single thing to concentrate on ahead of everything else and working out how to make it a best-in-the-world experience.

**Chosen area.** That single thing, in Wu's account, is largely the whole flow by which a person works with and uses a full remote agent.

**Practice inside the company.** Wu said that, at the time of the conversation, Cognition's own engineers no longer typed code; they could hand instructions and prompts to agents, which then carried out the work. He expected the need to type code to last not much longer for people generally, while noting that he personally loves doing it.

**Long-range goal.** Yan set out what he called the "far-out vision." In it, Devin would be more than an IC (individual contributor) engineer. It would receive much higher-level goals, come up with its own tasks, and spin up its own engineering team to execute on them. Yan presented this as a distant aim, not as something Devin already did.